An official validator, public platform tests and compatibility reporting are grouped into one effort for MCP Apps, the extension that provides interactive user interfaces over the Model Context Protocol (MCP). Ido Salomon (@idosal) champions the effort, which is In Progress rather than finished in the MCP Apps Working Group charter, initial version 2026-05-21. The charter calls this workstream conformance and cross-host interoperability.